**Q: I'm new to administering Claude. We turned on SSO last week. Do people get added to our organization automatically now?**

Not by default. After single sign-on (SSO) is enabled, you decide how users are added by choosing an option in the **User provisioning** section of your **Organization and access** settings. The default is **Invite only**, under which users are added and removed directly in your Claude or Claude Console settings.

If you want automation, the same section lets you select Just-in-Time (JIT) provisioning, which provisions users when they first log in. SCIM directory sync, for automatic provisioning and deprovisioning, is covered in the "Set up JIT or SCIM provisioning" guide. SSO is available for Team plans, Enterprise plans and Console organizations.